Attendance, top registration questions, dietary requirements and revenue are the four items that one example prompt asks Claude to gather into a wrap-up for a Leadership Summit event. Producing a wrap-up like this, or another custom report, is among the uses shown for the RSVPify connector, which connects Claude to the RSVPify event operations platform and is listed in the Claude marketplace.